**Self-test: getting a JWT-SVID into an Anthropic SDK**

A JWT-SVID is the signed token a SPIFFE workload exchanges for Claude API access under Workload Identity Federation. Cover each answer and try to recall it.

**1. Which go-spiffe v2 calls supply the token in Go?**
`workloadapi.NewJWTSource(ctx)` opens a source on the SPIFFE Workload API, and `defer source.Close()` releases it. `source.FetchJWTSVID(ctx, jwtsvid.Params{Audience: audience})` fetches the SVID, and `svid.Marshal()` turns it into the string to return.

**2. What shape does the Anthropic Go SDK expect for that logic?**
A `func(ctx context.Context) (string, error)`, handed to `option.WithFederationTokenProvider` when the client is built.

**3. Complete the client: what goes into `option.FederationOptions`?**

```go
client := anthropic.NewClient(
	option.WithFederationTokenProvider(fetchJWTSVID, option.FederationOptions{
		FederationRuleID: os.Getenv("ANTHROPIC_FEDERATION_RULE_ID"),
		OrganizationID:   os.Getenv("ANTHROPIC_ORGANIZATION_ID"),
		ServiceAccountID: os.Getenv("ANTHROPIC_SERVICE_ACCOUNT_ID"),
		WorkspaceID:      os.Getenv("ANTHROPIC_WORKSPACE_ID"),
	}),
)
```

Here `fetchJWTSVID` is the function from question 2, and `option` is imported from `github.com/anthropics/anthropic-sdk-go/v2/option`. The four fields identify the federation rule, organization, service account and workspace.

**4. A workload is written in neither Go nor Python. Is it locked out?**
No. It can obtain the JWT-SVID from its runtime's SPIFFE Workload API client or by running `spire-agent api fetch jwt`, then write the token to a file.

**5. How does the SDK find that file?**
Through `ANTHROPIC_IDENTITY_TOKEN_FILE`, set to the file's path. The SDK rereads the file at each token exchange.

**6. Which SDK has no choice but the file?**
Java, because the Java SDK doesn't accept a token provider. The file-based method works in every SDK language.